# Troubleshooting: null values in List User Activity rows

This entry applies to List User Activity, `GET /v1/organizations/analytics/users`, the beta Claude API endpoint for per-member usage in Claude Enterprise organizations (API key scope `read:analytics`). Several fields are null under defined conditions.

**`user` is null.** The row is aggregated across users, as happens with `group_by[]=rbac_group_id`. A per-user row instead carries `id` (`user_...`), `email_address` and a `type` of `"user"`.

**`distinct_user_count` is null.** This is the normal value for a per-user row. The field gives the number of distinct active users behind a row and is filled in only for grouped rollups requested with `group_by[]`. With `starting_date` (date-range mode), it is an exact distinct count of the group's active members over the window, never daily values added together.

**`claude_apps_tagged_request_count` is null.** The field counts a user's requests to Claude models that ran under a tag, in any product. Check these causes:

- The organization doesn't have tags available.
- The date range exceeds 31 days.
- The rows are grouped.
- The request filters by `rbac_group_id` or `project_id`.
- The counts can't be read.

**`connector_file_download_count` or `connector_file_upload_count` is null.** These count completed connector file transfers, and both are null in four situations: the organization has a customer-managed encryption key, the row is filtered by project, no covered day was measured, or the value cannot be read for the request. Counting starts on 2026-12-14, so a range that begins before that date reflects only the days from then on.